**`tunnel-setup` versus the Docker Compose prompt**

`tunnel-setup` is the Secret, in the `mcp-tunnel` namespace, where a Helm install of a Claude Enterprise MCP tunnel keeps a new setup token before setup runs. Docker Compose has no matching step. Nothing is stored in advance there, and the token is pasted at a prompt as setup starts. An install with another install name uses that name in place of `mcp-tunnel`. For research preview tunnels, this describes release 3.0.0 or later.